Counting the refusals in an ended Claude Message Batch needs a two-part condition, because requests declined by a safety classifier are reported as successful results. In Python, the code takes each entry's `result` and tests both `result.type == "succeeded"` and `result.message.stop_reason == "refusal"`. Only entries that pass the two checks together are refusals.

```python
client = anthropic.Anthropic()
refused = 0
for entry in client.messages.batches.results(batch_id):
    result = entry.result
    if result.type == "succeeded" and result.message.stop_reason == "refusal":
        refused += 1
```